**What Allowed network hosts covers**

The **Allowed network hosts** setting in Claude for Government is an egress allowlist that governs three kinds of outbound traffic from Claude Desktop. The first is shell commands and package installs in Cowork sessions, which run in the sandbox virtual machine. The second is sandboxed shell commands in Code sessions on macOS and Linux. The third is the host-side web fetch tool in Chat and Cowork. Two things sit outside its scope: web search, which routes through the Claude for Government service, and connector traffic.